**Q:** Our deploy script updates an agent's `tools` and never mentions `multiagent`. Next sprint a teammate wants to move that agent to the `multiagent_20261001` type. What survives in each case?

**A:** Your script is safe. In Claude Managed Agents (beta), an `agents.update()` that leaves `multiagent` out keeps the whole stored block as it is.

Your teammate's change works differently. An update that changes the block's type replaces the whole block instead of merging into it, so the request has to carry every multiagent setting the agent should end up with. The level-by-level merge, where omitted keys keep their stored values, happens only when you send the `multiagent_20261001` type to an agent that already has it.